An operations dashboard at a translation agency has a Stop button for bulk subtitle jobs that a Go backend sends to Claude. After the click, the developer needs something to show on screen and isn't sure what status to expect back.

These jobs run on the Message Batches API, which processes Messages API requests asynchronously. In the Claude Go SDK, `client.Messages.Batches.Cancel` returns two values: the batch object and an error. The returned batch's `ProcessingStatus` field reads `"canceling"`, so the button handler can display that value directly.

```go
canceled, err := client.Messages.Batches.Cancel(ctx, batch.ID, anthropic.MessageBatchCancelParams{})
if err != nil {
    log.Fatal(err)
}
fmt.Println(canceled.ProcessingStatus) // "canceling"
```

Check `err` before reading the batch. A handler that compares the returned status with the word "canceled" is testing for the wrong string, because the value after this call is `"canceling"`.